To earn a place in a Claude-powered app, a team of models has to outperform something that requires no team at all: one model with its effort setting turned up or down. That adjustment is free to make, so an eval-driven cost-reduction search treats it as the standard for every proposed multi-model topology. The search has already mapped those single-model results in Step 2, and the map is the model×effort frontier.